What replaces a thinking-off configuration when an application leaves Claude Sonnet 5.5 for Claude Sonnet 5.6? The newer model can't run with thinking disabled, so such code should switch to `low` effort combined with adaptive thinking. Two ways of requesting the mode exist. One is to drop the thinking field from the request (`thinking`, or `Thinking` in C# and Go). The other is to state the mode outright by sending `thinking: {"type": "adaptive"}`.